**Filling in a missing summary while an order check is pending**

A wholesale ordering assistant has a fallback: if the automatic summary is empty, it writes its own and opens a new conversation. It uses Claude API message threads with threshold compaction (beta, the `compact_20260112` edit), plus async tools for supplier stock checks, calls that can return several results.

One day the `compaction` block has `content` set to `null` while a stock check's latest `tool_result` shows `status: "running"`. The fallback is wrong here. A thread started from a self-written summary doesn't contain the call, so the later stock results have no call to answer.

Two options keep the call alive: send the same request again, or send the full conversation without `thread`. When `stop_reason` is `"refusal"`, meaning safeguards blocked the summary, choose the full conversation without `thread`.